STALE sources are outdated content superseded by newer versions, according to the discover-brand source ranking in Tribe AI's Brand Voice plugin. They get the lowest trust weight, 0.1, and are to be flagged for review rather than relied on. Four signals mark a document as STALE: it is an older version when a newer one exists, it is pre-rebrand material after a rebrand, it is explicitly marked as deprecated, or it is more than 2 years old without updates.